**Q: Say something in my house is damaged and I open MaestrIA. What do I give it and what comes back?**

MaestrIA, Benjamin Torralbo's home repair web app from the Built with Opus 4.7 Claude Code hackathon, asks for three things: photos of the problem, a description by voice or text, and your location. Claude streams its reasoning in real time, with animated bounding boxes over the photos. It then delivers a structured diagnosis covering what's broken, the material, a severity from 1–5, and a project budget and time estimate. After that, the agent renders a map of nearby maestros, meaning skilled tradespeople, filtered by trade, while a second agent drafts a WhatsApp message for you to send.